An agent's configured MCP server endpoints may not be among the domains in `allowed_hosts`, the list of hosts a container can reach under `limited` networking. In the Anthropic Terraform provider, outbound access to those endpoints is granted with a boolean on the `anthropic_beta_environment` resource, `config.cloud.networking.limited.allow_mcp_servers`.

```terraform
limited = {
  allow_mcp_servers = true
}
```

It is `false` by default. Once set, taking it out of the configuration leaves the current setting in place.